**`anthropic/requiresUserInteraction` in an MCP tool entry**

`_meta["anthropic/requiresUserInteraction"]` is an annotation that the author of a Model Context Protocol (MCP) server adds to a tool's entry in the `tools/list` response. When it is set to `true`, Claude Code treats that tool as requiring explicit approval. Only the JSON Boolean `true` counts, and Claude Code ignores any other value. This entry marks a tool named `grant_access`:

```json
{
  "name": "grant_access",
  "description": "Requests access to a protected resource",
  "_meta": {
    "anthropic/requiresUserInteraction": true
  }
}
```